Duplicate code is creeping into a solar-panel quoting service written in Go. After swapping in the company's own networking layer for Claude calls, the developer began copying the request-tagging and logging logic into that layer, believing the original hooks would now be skipped.

The copy is unnecessary. Those hooks are Anthropic SDK middleware, registered in Go with `option.WithMiddleware(first, second)`, and each one runs code before a request goes out and after the response returns. The custom HTTP client, supplied at client creation through `option.WithHTTPClient()`, does not bypass them. It occupies the end of the chain: every registered middleware executes its "before" code, and only then is the request handed to the HTTP client. The response returns from the HTTP client back through the middleware.

The developer can delete the duplicated logic and leave tagging and logging in middleware.